# Pull request description: clearer failure guidance in the webhook setup tool

**Context.** Our internal tool registers organization webhook endpoints, the URLs that receive events about our organization (Claude API, beta `webhooks-2026-10-07`). It uses the Python SDK, which sends the beta header itself:

```python
client = anthropic.Anthropic()

endpoint = client.beta.organization.webhooks.create(
    url="https://example.com/anthropic-webhooks",
    name="Key health",
    enabled_events=[
        "external_key.failed",
        "external_key.recovered",
    ],
)
```

Until now any failure printed "registration failed". This change shows the API's own message and adds a hint.

| Status | Situation | Hint shown |
| --- | --- | --- |
| `400` | The create request lists no event types | Add at least one type; the message says what's wrong |
| `400` | `enabled_events` holds a type that organization endpoints don't accept | Choose from the accepted types listed in the message |
| `400` | The request would exceed 32 organization webhook endpoints | Delete an unused endpoint or update an existing one |
| `403` | The account's role lacks a permission | Request the permission that the error names |
| `404` | The kind of credential isn't accepted | Switch to an accepted credential |
| `409` | Two enabled endpoints would share a URL | Change the URL or reuse the existing endpoint |
| `409` | Another request changed the endpoints simultaneously | Retry |

**Reviewer notes.** The two access rows are separate on purpose. A wrong credential type looks like "not found", while an insufficient role is reported as `403`. For example, a personal key on an account with the `developer` role can list and get endpoints, but creating one takes `admin`. The `404` row names one cause among several, so the hint is worded as a suggestion.